**What happened to Claude-drafted feedback in Claude Code**

Claude-drafted feedback was removed from Claude Code on December 7, 2026. The environment variable that controlled the feature went with it on the same date. Anyone who finds a line for that feature in an older shell profile or in the `env` block of a `settings.json` file is looking at that removed variable, whose name was `CLAUDE_CODE_SEND_FEEDBACK`.